A condition such as "disclosure to affected parties required before launch" implies a public commitment, so it may call for wording in the privacy policy. Conditions of that kind, together with the approved practice itself, are pulled from triage results that ended in PIA REQUIRED (a Privacy Impact Assessment is needed) or PROCEED. Two things are then flagged: conditions needing policy language, and approved practices the policy leaves uncovered. This step is part of the sweep run by policy-monitor, a skill in the privacy-legal plugin of Anthropic's claude-for-legal repository.